A case that Anthropic sends on a Monday and your team first notices on Thursday has already used three of its 7 days. The response period runs from sending, so watching your storage bucket has to be part of your team's routine. This timing applies to Safety Cases in Enterprise Frontier Safeguards, which is in beta on Claude Models on Google Cloud (Anthropic managed).